**Q: I like nested configs. Can `REVIEW.md` include `review-backend.md`, which then includes `review-api.md`? Or could I just link to the files in Markdown?**

Neither approach works. Includes in Claude Code's Code Review go one level deep, so each file needs its own `@` line in the root `REVIEW.md`:

```markdown
@review-backend.md
@review-api.md
```

An `@` line inside an included file isn't expanded and stays as plain text. The same goes for an `@` line in a subdirectory `REVIEW.md`, such as `services/billing/REVIEW.md`. Included skill files (`SKILL.md`) are handled differently: an `@file` reference there reaches the review as plain text or as a placeholder. A Markdown link to another file isn't an include at all. Even in the root file, `@` lines are expanded only when `REVIEW.md` is read from a protected branch.